Within minutes of Docker's disk running out of space, PostgreSQL can shut down, and a Docker Compose install of self-hosted Claude Managed Agents then fails to serve reads as well as writes. The way back is the full-disk recovery sequence. You select a volume from a session you can spare and stop the containers. Copying that volume's files comes next and is optional, because the following step deletes the volume for good. After that, you restart the database and take steps to keep the disk from refilling.